**Getting the MCP weather server listening for hosts**

To have the finished Python weather server wait for messages from a Model Context Protocol (MCP) host like Claude for Desktop, launch its script through `uv`, the tool that sets up the tutorial's Python project and environment. The project needs Python 3.11 or newer and version 2.4.0 or newer of the Python MCP SDK. The script is `weather.py`, so the command is:

```bash
uv run weather.py
```